**Shift handoff: open Safety Cases API items**

Our job sends message reads, which are Safety Cases API requests to read a flagged message, on Claude Platform. The workspace has a customer-managed key. Here is the state at the end of my shift.

**Closed: 401 on reads.** The credential had expired. A 401 on a message read means invalid, expired, or revoked, and only a new credential fixes it, so I obtained a new access token for flagged messages.

**Closed: a burst of 429 errors.** I retried later and the requests went through. Treat a 503 the same way at first. For colleagues who work on Claude Platform on AWS or Claude Models on Google Cloud (Anthropic managed), message reads there must also stay within their rate limit.

**Open: 400 with `customer_storage_refusal_unattributed`.** This value of `error.details.error_code` says that either our customer-managed key or our bucket refused the read, and Anthropic can't tell us which. I checked the key. Please check the bucket too, fix what you find, and try again.

**Open: one message keeps returning 503.** A repeated 503 in a workspace with a customer-managed key calls for a key check, which is done. If the next attempt fails, investigate the message another way.

**If every read starts returning 404.** Confirm that the job still sends the access token, check the limits on message reads, and retry later. Should the errors continue, contact our Anthropic account team about two possibilities: that Anthropic hasn't turned on message reads for the organization, or that the organization has lost Anthropic's approval to turn off Anthropic Human Review.